**Trespass to land template (claim-chart skill)**

The trespass to land entry in the claim-chart skill's element templates, in Anthropic's claude-for-legal repository, takes its baseline from Restatement (Second) of Torts § 158. It lists three elements: the plaintiff's possession of the land, the defendant's intentional entry (or causing entry of a thing), and the absence of consent or privilege. Like every template in that library, it is a baseline rather than the controlling law.